A travel planner recommends one train route over another, and customers keep asking why. The developer already streams replies from Claude and wants to know which request setting gives him a short account of the reasoning to put on screen.

The setting is `display`, and it belongs inside the `thinking` field of the Messages API request. Setting `display` to `"summarized"` streams a summary of Claude's thinking, which is the reasoning Claude does before answering. In the Python SDK the request looks like this:

```python
client = anthropic.Anthropic()
prompt = "Is a 3-hour direct train better than a 2.5-hour trip with two changes?"

with client.messages.stream(
    model="claude-opus-5-6",
    max_tokens=16000,
    thinking={"type": "adaptive", "display": "summarized"},
    messages=[{"role": "user", "content": prompt}],
) as stream:
    for event in stream:
        print(event.type)
```

`display` sits next to `type` in the same dictionary. When Claude thinks, the summary arrives in `thinking_delta` events, separate from the `text_delta` events that hold the recommendation.